Knowing that Claude's prompt cache broke and knowing where it broke call for different tools. Token counts in the Claude API response's `usage` object settle the first question, since reads fall sharply and often reach zero. They cannot settle the second, because a read can occur only at a position where an earlier request wrote a breakpoint. To pin down the divergence, compare the request payloads directly or opt in to cache diagnostics, a server-side comparison available on platforms that support it.